**In Claude Security's `ci-review` skill, aren't PATCH SPEC and PATCH REVIEW BRIEF just two labels for one patch document?**

No, they are separate files with different roles. PATCH SPEC is described as "the patch products contract". PATCH REVIEW BRIEF is described as "what a patch's researcher is asked". The `ci-review` skill, which is the scan that the Claude Security plugin's GitHub Action runs, lists them this way:

```
- [PATCH SPEC (the patch products contract)](${CLAUDE_PLUGIN_ROOT}/skills/claude-security/specs/patch-spec.md)
- [PATCH REVIEW BRIEF (what a patch's researcher is asked)](${CLAUDE_PLUGIN_ROOT}/skills/claude-security/specs/patch-review-brief.md)
```

They share a folder, `skills/claude-security/specs/` under the plugin root, but the contract is `patch-spec.md` and the researcher's brief is `patch-review-brief.md`.